An insurance-quote app tracks its bucket with a single flag: a "broken" message from Anthropic sets it, and a "fixed" message clears it. The code throws an error when two "broken" messages come back to back.

Those messages are `external_storage.failed` and `external_storage.recovered`, the customer-owned storage events of organization webhooks (beta, Claude API). Either one can be missed, so strict alternation isn't promised. A handler may see `external_storage.failed` twice running, or `external_storage.recovered` with no failure ahead of it, and should accept both sequences.

The flag also needs other inputs. While the app sends requests, it should watch that objects are arriving in the bucket. It should also catch up on missed events at a regular interval, such as once a day, by checking that the endpoint's `state` is `enabled` and listing the organization's buckets to look at their status.